**Q: My designer wants thumbs-up and thumbs-down buttons under each AI Companion answer in our Windows Zoom client. Is there anything in the Meeting SDK to connect those to?**

There is. In the Zoom Meeting SDK for Windows, each AI Query answer reaches `onReceiveQueryAnswer` as an `IMeetingAICompanionQueryItem`, and that item has a `Feedback()` method for sending the user's opinion of the answer's quality. Pass `MeetingAICompanionQueryFeedbackType_Good` for a good answer or `MeetingAICompanionQueryFeedbackType_Bad` for a bad one.

```cpp
pQueryItem->Feedback(MeetingAICompanionQueryFeedbackType_Good);
// or
pQueryItem->Feedback(MeetingAICompanionQueryFeedbackType_Bad);
```

The Windows example in the partner-built Zoom plugin (anthropics/knowledge-work-plugins) shows these calls commented out, inside the branch where `GetErrorCode()` returned `MeetingAICompanionQueryRequestError_OK`, to be used if the user indicates quality.